In "Preparing your security program for AI-accelerated offense," Anthropic compares AI model scans of older code with rollouts of static application security testing (SAST) tooling. According to the guidance, a well-structured model scan typically produces fewer findings than a SAST rollout, but a higher share of those findings are real. Anthropic therefore advises organizations to budget for remediation and to plan engineering time for fixing the bugs that the scan uncovers.